An engineer on a real-estate listings team is annotating her service map. The team's listing assistant runs on Claude Managed Agents and remembers brokers' style preferences through memory stores, the beta feature for cross-session memory. She wants to label each API route with its data-handling status and needs to know which routes share one label.

The Managed Agents status has two parts. It is not eligible for HIPAA, and it is not eligible for zero data retention (ZDR), except for self-hosted Managed Agents under Legacy ZDR. That status applies to three endpoints:

- `/v1/agents`
- `/v1/sessions`
- `/v1/environments`

She can put the same label on all three. Beside `/v1/sessions`, a further note is useful: sessions are stateful resources, and their transcripts persist until they are deleted.